`CanUseTool` is the type alias for tool permission callback functions in the Python Agent SDK.

```python
CanUseTool = Callable[
    [str, dict[str, Any], ToolPermissionContext], Awaitable[PermissionResult]
]
```

The callback receives three arguments. `tool_name` is the name of the tool being called, `input_data` holds the tool's input parameters, and `context` is a `ToolPermissionContext` with additional information. Its awaitable resolves to a `PermissionResult`, a union of two result types:

```python
PermissionResult = PermissionResultAllow | PermissionResultDeny
```